During code review of a veterinary clinic's appointment-reminder writer, one engineer asks why the Claude API version in the config file looks like a calendar date, and whether `2023-06-01` is still the current one.

Claude API versions are named by date, and the chosen date travels in the `anthropic-version` request header. Three versions exist:

| Version | Place in the history |
|---|---|
| `2023-01-01` | Initial release |
| `2023-06-01` | Second version |
| `2026-10-21` | Newest version |

The config file is therefore one version behind. Anthropic recommends using the latest API version whenever possible, which makes `2026-10-21` the target for the reminder writer. The move deserves a check of the request code first, because `2026-10-21` removed some Messages API inputs, among them `temperature`, `top_p` and `top_k`.